Drivers text a parking-garage number to ask whether spaces are free, and the developer wants Claude Sonnet 5.5 to reply without deliberating first. The familiar off switch, `thinking: {type: "disabled"}`, comes back as a 400 on this model.

On Claude Sonnet 5.5, thinking is turned off with a different type:

```
thinking: {type: "between_tools"}
```

This setting is for effort `high` or below, effort being the control for how hard the model works on a request. The default effort on Claude Sonnet 5.5 is `high`, so the garage bot already qualifies.

The setting should not be carried into an upgrade. Claude Sonnet 5.6, the current Sonnet, returns a 400 for `between_tools` because its thinking can't be turned off. If the garage moves to Claude Sonnet 5.6, the developer removes that value and chooses an effort level instead; the default there is `medium`.